# Questions and answers: taking Claude Managed Agents to real users

**What does a Managed Agents app need beyond a working agent?**
The Claude Cookbook tutorial on production setup, published April 8, 2026, listed five things to have in place before launch: MCP toolsets, vaults that hold credentials per end user, webhooks for human-in-the-loop work, resource lifecycle verbs, and inference geography pinning through `inference_geo`.

**Where do MCP toolsets sit among the ways to extend an agent?**
They are one of three extension patterns. The other two are custom tools and `resources=` mounts. What sets an MCP toolset apart is its target: an external server that implements the Model Context Protocol (MCP), at which the agent is pointed.

**Do I have to build storage for my users' tokens?**
No. A vault is a container of one user's credentials, and with vaults you neither run your own secret store nor send tokens along with every request.

**How can I tell on whose behalf an agent acted?**
The audit trail is tied to the vault. Because each vault belongs to a single end user, you always know which person the agent was working for.

**When is `inference_geo` relevant?**
It is the Managed Agents control for residency. Use it when compliance requires model requests to run in a specific region, and it pins inference to that geography.

**Does a vault decide where model requests run?**
It does not. Vaults govern whose credentials are used against an MCP server, while `inference_geo` governs the region in which model requests run. They are separate items among the five production pieces.